Priya runs the social accounts for a small ceramics studio. She posts short videos, daily updates and swipeable photo sets on Instagram from a professional account, and she wants help from Claude in reading the numbers behind them.

A plugin in the Claude marketplace is built for this: Instagram Insights – Automations.app. Its listing says it analyzes Instagram Insights, the platform's analytics, for professional accounts. The coverage matches what Priya posts and tracks. On the content side it handles Reels, Stories and carousels. On the measurement side it handles reach, engagement, retention and follower growth.

To set it up, Priya opens the listing at claude.com/marketplace/plugins/instagram-insights-automations-app and selects "Add to Claude". The plugin is a set of nine read-only skills, and they work from authorized exports or from data already available in her host.